`https://api.anthropic.com` is the value that Anthropic expects when it checks who an Okta access token is intended for. The value is fixed, so a team federating an Okta service app to the Claude API through Workload Identity Federation does not choose its own. Enter it as the audience of the Okta custom authorization server, which then places it in the `aud` claim of issued access tokens.